A technical lead at a logistics company is drafting an internal proposal and wants a published account of why Anthropic moved away from building one agent per job. The piece to read is Anthropic's article "Building agents with Agent Skills: Equipping agents for specialized work," dated January 22, 2026. It set out to explain why Anthropic stopped building specialized agents and started building skills instead, and how that shift changed its thinking about extending agent capabilities.

For the proposal's glossary, the article supplies a definition. Agent Skills are organized folders of instructions, scripts, and resources. Each folder is built around a file named SKILL.md, and agents discover and load these folders on demand to do specialized work.